A live run showed the coding agent doing what its revised prompts asked. CDK infrastructure and stubs went into the first commits, the SSM deploy-state record was polled, full handlers followed only once deployment had succeeded, and `frontend/.env` was created holding `VITE_API_URL`. On that evidence, CLAUDE.md in Anthropic's riv2025-long-horizon-coding-agent-demo (since archived, and then configured with `us.anthropic.claude-opus-4-6-v1`) recorded the CDK-first wait-then-wire flow as verified on 2026-02-26.